**A `while True` around the publish step**

A recycling plant's overnight job updates a sorting-rules plugin inside a loop that has no pause and no exit. One night the server errors kept coming, and the loop ran until morning.

Repeated uploads through the Plugins API on Claude Platform need two controls. First, wait with backoff between uploads. Second, set a limit of your own on how long to keep trying. When the job reaches it, stop and contact support with the `request_id`, which means that the job should log that value for each failure.

Between attempts, check what was stored. For Create a version, list the versions and compare them with the `latest_version_id` recorded beforehand. An attempt that ended in a `5xx` or no response might have been stored, and a single version cannot be deleted.